"Make a booking page" is the typical opening message in a no-code tool for yoga studios. Class sizes arrive three messages later, and the cancellation rule arrives after that. The tool generates code with Claude Sonnet 5, and its developer wonders whether this slow trickle of requirements has a cost.

It can. With Claude Sonnet 5 in coding products, vague or underspecified prompts that are filled in bit by bit across several user turns tend to lower token efficiency, and sometimes performance as well. A clear, accurate first human turn that covers the task, the intent and the relevant constraints can help maximize autonomy and intelligence while keeping extra token usage after user turns small. The developer can gather those details in an intake form and send them together:

```text
Task: build a class booking page.
Intent: let members reserve a spot from their phones.
Constraints: 12 spots per class; cancellations close 2 hours before start.
```